`enableHD` and `enableFullHD` are options passed to `client.init()` in the Zoom Meeting SDK for Web. Per the Zoom plugin's Meeting SDK web reference, `enableHD: true` enables 720p and defaults to true for SDK 2.8.0 and later. `enableFullHD: true` enables 1080p for webinar attendees and applies to SDK 2.9.0 and later.

```javascript
await client.init({
  zoomAppRoot: document.getElementById('meetingSDKElement'),
  language: 'en-US',
  enableHD: true,
  enableFullHD: true,
});
```